Reasons such as `compact`, `include`, `path_glob_match`, `nested_traversal`, and `session_start` let a Claude Code hook respond to why instructions were loaded; they are matchers for `InstructionsLoaded`. To distinguish a directory added by `slash_command` from one added by `register_repo_root`, filter the `DirectoryAdded` event. Where a configuration change came from (`skills`, `policy_settings`, `local_settings`, `project_settings`, or `user_settings`) is what `ConfigChange` filters on.

```json
{
  "hooks": {
    "InstructionsLoaded": [
      {
        "matcher": "session_start|compact",
        "hooks": [
          { "type": "command", "command": "/path/to/on-load.sh" }
        ]
      }
    ]
  }
}
```